A brand designer is in a meeting where her colleagues compare AI models only by price and measurable scores. She believes that how users feel when they receive advice matters too, and she wants a precedent for weighing it.

Lex, an AI-powered writing platform, offers one. According to Anthropic's case study, Lex's decision to use Claude was also based on qualitative improvements in user experience, alongside considerations such as cost.

Founder Nathan Baschez explained the reasoning: "We focus on how the advice impacts users emotionally. It's like casting the right actor - Claude's 'voice' matched the brand and user experience we wanted to create." The casting comparison treats the model as a performer whose manner has to suit the role. The designer can point out that for Lex the test was whether the model's voice fit the brand and experience the team intended.